**Building a deck from scattered sources with Claude Cowork**

Preparing a board presentation often means piecing a quarter together from chat channels, email threads, shared folders and spreadsheets. Claude Cowork can do that gathering. It chases leads across scattered sources, brings out what none of them shows alone, and builds a presentation around the through-line. Claude Academy lists this use case at about 15 minutes.

The research proceeds outward from a starting point, and Claude needs no direction at each step. It takes search terms from what it reads, follows the people it finds to their updates, and follows those updates to the data they reference. When two sources disagree, it reconciles them. Claude can keep this up for as many steps as the task requires, so by the time it builds slides it is working from evidence that it collected and cross-referenced itself.

Since each document supplies the next search, the choice of first document matters. A project tracker or a kickoff doc serves well, because a document naming people, channels and files gives Claude more threads to follow. Pair it with an instruction to work outward: "Follow each person across their channels, emails, and documents they reference. Check data against other sources."

In Claude Academy's board-deck example, the research ends in three files saved locally:

- `q3-board-deck.pptx`, a 14-slide PowerPoint presentation with narrative structure, speaker notes and anticipated board questions
- `q3-data-appendix.xlsx`, an Excel appendix of supporting data in six tabs
- `q3-executive-brief.docx`, a two-page Word pre-read for executives